**I went looking for marketplaces under `organization.plugins` in the TypeScript SDK and found nothing. Aren't they nested there?**

They sit next to plugins instead of inside them. The Anthropic TypeScript SDK exposes plugin marketplaces as a separate beta resource, `client.beta.organization.pluginMarketplaces`:

```ts
client.beta.organization.pluginMarketplaces.retrieve(marketplaceID, { ...params })
client.beta.organization.pluginMarketplaces.update(marketplaceID, { ...params })
client.beta.organization.pluginMarketplaces.list({ ...params })
```

`retrieve` sends a GET to /v1/organizations/plugin_marketplaces/{marketplace_id}, and `update` sends a POST to that same path. Each takes a marketplace ID and returns a `BetaPluginMarketplace`. `list` needs no ID: it calls GET /v1/organizations/plugin_marketplaces and returns a `BetaPluginMarketplacesPageCursor`.